Thinking rose from 234–275 tokens to 2,958–6,427 between the top two settings when Anthropic tested one prompt three times per level on Claude Opus 5.5. Output tokens climbed with it, from 655–722 to 3,352–6,835, or about 5–10 times as many. No other pair of neighboring settings showed a gap that large. The lower setting was `xhigh` effort and the upper one `max` effort, where effort is Claude's token spend per response. The advice for `max` is to reserve it for cases with a measured gain.